A Microsoft Entra Conditional Access device policy for Claude's Microsoft 365 connector should not be changed to "require a compliant device or multi-factor authentication" as a workaround. In Anthropic's testing with work or school accounts, the stored connection carries a record of the device a member connected from, and the multi-factor authentication (MFA) proof carries through in the same way. With either condition accepted, the policy can end up satisfied for every member, and the device requirement stops doing anything reliable.